fastText, a 20,000-line C++ data classification library, was the second library that Wiz engineer Liron Levin migrated to Go with Claude Code, after the Python PDF library pypdf. Anthropic's customer story about Wiz says the conversion took two days and that Claude Code wrote Go assembly code as part of the process. The result was 5,434 lines of verified Go code, which passed 100% of model validation tests.